Months ago, a colleague of Hana's at a property management firm deleted a customer's profile, which removed it from a Workspace. Now Hana wants to reuse that old Workspace by attaching a profile to it, and the call fails with HTTP 400.

In the response from the Claude API's Update Workspace endpoint (`POST /v1/organizations/workspaces/{workspace_id}`), the value of `error.details.error_code` is `user_profile_cleared`. It means that an earlier delete of a user profile removed it from the Workspace, and a user profile can't be attached to that Workspace again. Setting `user_profile_id`, the body parameter that attaches a profile, will not succeed there.

The fix is to create a new Workspace for the user profile. Hana should stop retrying against the old Workspace ID and start with a fresh one.